`coupling_map.py` is the script that produced the traffic and token numbers behind the per-agent verdicts in the single loop plan for the support-desk example of anthropics/single-agent-loop-kit (the as-tool run, audit date 2026-10-09). Its input was `traces/traces.jsonl`, which held 200 traces with 322 subagent calls from 2026-09-01 to 2026-09-02. The plan names `single-loop/inventory.tsv` as the backing record for those verdicts, which say what happens to each agent of the example app.